**Anthropic found delegation wins on routine jobs with occasional expensive runs, so accuracy must hold up too and I only need to watch the bill, right?**

That conclusion goes further than the evidence. For routine work with a long cost tail, Anthropic's measurement of the orchestrator strategy (a frontier Claude model handing work to lower-cost workers) included only problems that the delegated configuration answered correctly in every run. It came from an easy slice of BrowseComp on earlier models. Because the problems were selected that way, the result doesn't show how delegation scores on problems it sometimes misses. Measure this case on your own tasks before adopting it, and record accuracy next to cost for both the delegated setup and the single model.